**Reconnecting `events/stream` in MCP**

`events/stream` is also the reconnection method for push delivery in the Model Context Protocol Events extension (SEP-3415, created 2026-10-05). If the connection drops on HTTP, or the server stops sending on stdio, the client sends a new `events/stream` with the same subscription and its last known cursor, the opaque position marker supplied by the server. Clients SHOULD wait a random jitter first, so that a server restart does not bring every client back at the same moment.